**No activity for the page going off, so it stayed on all quarter?**

*I searched the Activity Feed for the last three months and found nothing about the Security posture page being turned off. Can I report that it was on throughout?*

That search does not support the conclusion. The Compliance API's Activity Feed does not record each time the Security posture page is turned off or on, so an empty result leaves the question open. For the same reason, do not rely on a detection rule, such as one in your security information and event management (SIEM) system, to catch the page being switched. A rule that stayed silent tells you only that no matching activity arrived.